**Per-participant audio versus mixed audio in Zoom raw capture**

An app capturing raw Zoom audio on Windows can get each participant's audio separately, or the whole meeting mixed together as attendees hear it. The per-participant stream has a limit: phone participants are excluded from it. Individual audio comes through `onOneWayAudioRawDataReceived`, and the mix comes through `onMixedAudioRawDataReceived`. Both belong to `IZoomSDKAudioRawDataDelegate` in the Zoom Windows Meeting SDK, as described by the Zoom plugin's guide in anthropics/knowledge-work-plugins.

```cpp
onOneWayAudioRawDataReceived(AudioRawData* data_, uint32_t node_id)
onMixedAudioRawDataReceived(AudioRawData* data_)
```